`settings`, in the response of Get effective organization settings (Anthropic's Compliance API), does not contain a fixed set of rows. Which rows appear depends on the organization you query. A setting is left out when that organization's administrators cannot change it, either because Anthropic policy controls it or because it is not available to the organization. Read an absent row as "not controllable by this organization's administrators". It does not mean "off".